The Common Room signals guide, included as signals-guide.md in the account-research skill of the Common Room plugin, has a principle about silence: "Absence of signals is a signal." Its example concerns a paid account. When such an account shows minimal usage and also has no community engagement, the guide treats that combination as a risk indicator.